An update for leadership can fit on one page: the overall progress percentage, a count of blockers, the workstreams at risk and the top 3 items that need executive attention. A user who already has a task tracker from Claude in Claude.ai can get this by continuing the conversation. Asking for a weekly status report prompts Claude to generate the executive summary from the tracker data.